Of 31 statistical claims in a mouse study on chronic sleep deprivation, 22 checked out, 3 showed minor discrepancies and 6 required attention. Below that tally came the critical issues with their implications, such as a sample size discrepancy affecting the statistical power and validity of all control group comparisons. This count, sort and explain layout is Claude's verification summary in the Claude Academy example of checking a paper against raw data in Claude.ai.